**From button and click count to member name in browser use**

Each combination of mouse button and click count that Claude's browser use tool (`browser_toolset_20260801`) supports has its own member. One press maps to `left_click`, `right_click` or `middle_click`, depending on the button. Two quick presses of the left button map to `double_click`. Three presses of the left button, which typically select a line or paragraph, map to `triple_click`. Should any of these clicks need keys held down, such as Shift alone (`"shift"`) or Ctrl with Shift (`"ctrl+shift"`), the chord goes in the optional `modifiers` input that all five share.